Before an OEE figure (Availability × Performance × Quality) goes into a plant's daily report, five things are worth confirming: that every planned asset shows up in the output, that run time does not exceed planned production time, that good, scrap and rework counts add up to the total count, that the composite sits within 0–100%, and that each of the three components does too. These five pre-reporting sanity checks are listed in `reference/oee.md`, the OEE reference of the daily-production-report skill in the Claude for Manufacturing plugin.